**Q: Does it matter how .5 gets rounded when I calculate the dimensions Claude resizes an image to? I've always rounded halves up.**

It matters, and rounding up is the wrong rule here. The Claude API sends exact halves to the even neighbor when it computes a resized image's dimensions, the same way Python's `round()` does:

```python
round(818.5)  # 818
round(819.5)  # 820
```

The rounding appears where the height is derived from a candidate width, as in `max(round(width / aspect), 1)`. A round-half-up function turns 818.5 into 819, so your prediction would differ from the API's by a pixel in such cases. When you write the calculation in a language other than Python, check how its rounding treats exact halves and implement half-to-even if it behaves differently.